Eligibility results, your record of which of your customers ("end customers") qualify for zero data retention (ZDR), drive routing in a shared workload. On the Claude API, Claude Platform on AWS, and Claude Models on Google Cloud (Anthropic managed), a workload that serves more than one group should choose each request's workspace from those results. A workload that changes workspaces can't reach some resources from its old one, so check which resources are scoped to a workspace.